A draft IAM policy at a pet-sitting marketplace grants a support lead `s3:GetObject` on the whole bucket so that she can read Claude transcripts and answer review cases. For a bucket made with the Terraform setup for Enterprise Frontier Safeguards (EFS) on Claude Platform, that is too wide. A single KMS key encrypts everything there, retained data included, so the S3 grants decide what a holder of `kms:Decrypt` can reach.

For reading, her own IAM policy should allow `kms:Decrypt` on the key, `s3:GetObject` under `transcripts/` and the review folders, and `s3:ListBucket` limited to those folders with an `s3:prefix` condition. Other folders get no S3 grant.

For writing responses, add `s3:PutObject` on `review-responses/*` and `kms:GenerateDataKey`. She must use the bucket's default encryption, as Anthropic cannot read a response under another KMS key.